An agent told to both find and check vulnerabilities in one step can self-censor and drop exploitable true positives. Anthropic saw this in its own scanning, where real bugs that an independent verification pass would have confirmed were discarded by discovery agents doing double duty. The two jobs aim at different things: finding favors recall, casting wide enough to include unlikely candidates, while checking favors precision, removing whatever cannot be exploited. The lesson appears in Anthropic's May 27, 2026 guide on scanning with Claude Opus, "Using LLMs to secure source code."